**Q: Surely I should write "slowly zooms in" in my prompts so the avatar clip isn't frozen? Using QuickDesign's UGC pipeline.**

The pipeline says not to. The UGC video pipeline in the QuickDesign skill (anthropics/claude-plugins-community) tells the agent to keep camera-motion verbs out of every prompt, and its examples are "slowly zooms in", "pulls back" and "static hold". The skill's reason is that its default model, Seedance 2.0 reference-to-video (`seedance-2.0-r2v`), produces natural micro-motion on its own, such as breathing, head turns and gestures. The rule covers any prompt, so it holds whichever transition style is in use. The skill points to `../references/first-frame-not-camera-motion.md` for more on it.